Moody's Credit MCP brings structured and unstructured credit inputs together in a single interface. Its Claude marketplace listing says that doing so "enables faster data-to-insight workflows." The listing adds that this supports more rigorous, consistent credit assessment, as well as continuous monitoring of three kinds of subject: entities, markets and portfolios. These benefits are stated as the listing's claims about the product.